**Finance asked what our Claude API latency experiments cost compared with what they signed off on. Where does that belong in the write-up?**

Put it in the section called "the rules written beforehand". In the report of a measured latency search (many changes to a Claude API workload compared on an eval), that section holds the decision rules that were written down ahead of the comparisons. It also states two budget facts: the measuring budget that was approved and how much was spent.

The measuring budget is what the search itself may use, agreed in dollars and time along with the plan. It is a separate decision from the cost limit per task, so approval of one should not be reported as approval of the other.